How should an agent know when a job has outgrown a few helpers? The maintainer of a school-bus routing service faces this when a locking-library upgrade touches dozens of files and the usual three reviewers can't cover them all.

With Claude Managed Agents (beta), the developer writes the threshold into the lead's `system` prompt. Direct subagent spawns suit a few tasks, whereas a workflow run handles work with many pieces better. Workflows are on by default in the `multiagent_20261001` config, and the prompt says when to start a run. In the Python SDK, with `reviewer` created earlier:

```python
system="Send the changed paths and invariants to three Concurrency reviewers. When the change touches more files than three reviewers can cover, start a workflow run that gives each file to a Concurrency reviewer instead.",
multiagent={"type": "multiagent_20261001",
            "subagents": {"type": "enabled", "predefined_agents": [reviewer.id, {"type": "self"}],
                          "inline_agents": {"type": "disabled"}},
            "workflows": {"type": "enabled", "predefined_agents": [reviewer.id],
                          "inline_agents": {"type": "disabled"}}},
```